The owner of a small moving company lets his dispatcher use Claude, and he has one question before linking it to his automated phone-calling service: could a careless request start dialing customers or drain his prepaid funds? The service is Bolna, a voice AI platform for building and running phone-calling agents.

According to its Claude marketplace listing, the bolna connector cannot place calls, start batches, purchase phone numbers, or spend balance. Those four actions are outside what the connector does.

It does let Claude list and inspect agent configurations, review call history and full transcripts, view call batches, check account info and wallet balance, and create or update agents. So the dispatcher can ask Claude how much is in the wallet or which batches exist, but Claude cannot spend that balance or launch a batch through the connector. Agent configurations can be changed through it, since creating and updating agents is supported.